Finding a novel therapeutic target is the job of a target discovery scientist, while strategic decisions and portfolio management fall to portfolio managers, research directors and team or project leads. Both groups are intended users of the same Claude integration, the Open Targets connector, which links Claude to the Open Targets Platform for identifying and prioritizing drug targets by disease association.